**Model profile: Claude Opus 4.5 and Claude Opus 5 under browser prompt injection**

Prompt injection is an attack that hides instructions in web content to make an AI agent act against its user. Anthropic's August 26, 2026 announcement for Claude in Chrome gave results for both Claude Opus 4.5 and Claude Opus 5.

**Claude Opus 4.5.** On Anthropic's initial evaluation, this model ran with extended thinking, since it lacks support for adaptive thinking, Anthropic's newer default. That differed from the November 2025 results, which had been run without extended thinking; Anthropic reported thinking-enabled results in 2026 because thinking cannot be disabled for Claude Fable 5, another model in the test. On the newer evaluation, whose stronger attacks were sourced by professional red-teamers, attacks that reached Opus 4.5 succeeded 17.6% of the time before any additional safeguards. The rate was 16.7% with the strongest safeguards available in November 2025, when the model ran with probes that scan web content for likely injections.

**Claude Opus 5.** On the initial evaluation, it ran with adaptive thinking at medium effort, as did Claude Sonnet 5 and Fable 5. On the newer evaluation, attacks that reached it succeeded 3.8% of the time before additional safeguards. With probes and the safety classifier that checks actions against the user's request, none succeeded.

**How Anthropic framed the results.** The company said that prompt injection "remains a moving target." In its account, the approach defends against current attacks, and the safeguards must also stay ahead of attackers whose methods evolve. Anthropic said that with each model release it keeps investing in more sophisticated automated systems for discovering attacks, for red-teaming and for building stronger classifiers.